A developer at a freight company keeps a shipment-tracking MCP (Model Context Protocol) server on an internal network. She wants Claude to call its tools, but the network team refuses to open any port to the internet, and her fallback idea is to copy shipment data to a public host every night.

MCP tunnels on Claude Platform fit this case. A connector called cloudflared runs inside the private network and dials outward, and Anthropic's back end then reaches the internal MCP server over that outbound-only connection. No inbound port is opened, so the firewall's inbound rules stay as they are.

The feature is in research preview. Before deploying anything, she has to request access at https://claude.com/form/mcp-tunnels.